**Can my agent still remember turn 3 after compaction?**

*A developer asks:* I'm about to turn on compaction for long pair-programming sessions on the Claude API. Does Claude keep the early messages somewhere, or should I worry about it forgetting things?

*Reply:* Plan for the possibility that it forgets. Compaction runs on the server: the model writes a summary, and that summary replaces the older turns. From then on, Claude reads the summary where those turns used to be, so what it can recall depends on what the summary kept. Before shipping, run your eval (your set of test tasks with quality checks) with compaction on, and include cases that ask about details from early in the session, such as a design decision made in the first few turns.